Cowork served IDC's product teams as the writer of first-draft plans, according to Anthropic's October 28, 2026 article about IDC Research (IDC). The teams gave Cowork their research and internal files, and it produced the initial version of the plan. Planning sprints that had taken three weeks took three days. The article also reported that writing a new test to check that code works took about 20 minutes, down from days.